Which tasks are still open, which are late, and what is a given colleague working on? Questions like these about GoHighLevel can be answered in a Claude chat by searching open, overdue and completed tasks using an owner, a customer, a date or words, along with a view of how much each person has to do. The Task Manager for GoHighLevel plugin provides this through its find-tasks skill.